Cloning an environment takes a construction-estimating vendor ten minutes. For a new product line, a developer runs the usual script against a second Azure subscription and gets a working connection to Claude in Microsoft Foundry. The first subscription has Anthropic's no-retention arrangement, and so does the vendor's Claude Console organization, so she assumes the clone has it too.

The second subscription starts without it. On Foundry, legacy zero data retention (Legacy ZDR) is off unless Anthropic has enabled it for that particular Azure subscription. ZDR on another Azure subscription doesn't carry over, and neither does ZDR on a Claude Console organization.

To get the same arrangement on the new subscription, she contacts the Anthropic account team or the Microsoft seller and requests Legacy ZDR for it. It's available to eligible customers under both hosting options, Hosted on Azure and Hosted on Anthropic, subject to Anthropic's approval.